**In a code review I spotted a `cache_control` field at the top of a Messages API request body instead of on a content block. Is that a bug?**

No, that placement turns on automatic caching, which the Messages API gained on February 19, 2026. With a single `cache_control` field in the request body, the system cached the last cacheable block by itself. As the conversation grew, it moved the cache point forward, so the developer had no breakpoints to place or relocate by hand. The style you expected, `cache_control` on individual blocks, is block-level cache control, and automatic caching was released to work alongside it. At launch, automatic caching was available on the Claude API and Microsoft Foundry.